**After I @-mention an MCP resource in Claude Code, I still have to tell Claude to go fetch it, right? I also assumed resources were plain text only.**

Neither assumption holds. When you reference an MCP resource with an @ mention, such as `@postgres:schema://users`, Claude Code fetches it automatically and includes it as an attachment. The exception is `claude -p`, where the mention stays plain text.

Resources aren't limited to text either. They can contain any type of content that the MCP server provides, including text, JSON, and structured data. Separately from @ mentions, Claude Code automatically provides tools for listing and reading MCP resources when a connected server supports resources.